Ingrid coordinates volunteers for a community garden. She has sent a batch of waivers out for electronic signature and has lost count of which ones have come back. Since she sent them through the Jotform Sign plugin for Claude, she has a direct way to find out: the plugin's listing says that users can "Track document status and manage signed documents in one place." The tools named on the listing include get_signing_status and list_submissions. Ingrid can ask in Claude about the status of a waiver she sent, and she can manage the signed ones in one place too, since Jotform Sign covers both the tracking and the management of signed documents.